"Commenter" and "Editor" access both let a person you invited by email (beta) comment on a Claude artifact, with restrictions. They can't mention people, and they receive no email notifications about comments. Asking Claude in a comment isn't possible, except for people with "Editor" access in a doc. Commenting is unavailable to them on a sheet and on any artifact that is also shared with "Anyone with the link."